**A message to another Claude Code session was not sent**

Size, frequency and target are the things to check when Claude cannot get a message out to another session. The text may exceed the size cap. A quick series of sends may have hit the amount a local session's inbox accepts. A session on another machine or in the cloud may be listed as unable to receive such messages, or a local reply target may have failed a safety check, for instance because it is symlinked. In these example cases Claude Code refuses to send the cross-session message. The feature requires v2.1.224 on macOS and Linux or v2.1.234 on native Windows, or later.